A developer who wants to extend what Claude can do can build a server and host it remotely, and a user who finds such servers can connect as many of them to Claude as they like. These are remote servers for the Model Context Protocol (MCP), the open standard linking AI apps with tools and data. The feature that makes them work with Claude across the web and desktop apps is Integrations, which Anthropic announced on May 1, 2025.